Ten minutes into a refactoring task at claude.ai/code, Viktor realizes the settings behind his session need a change. He looks under the message box for the control he used at the start, and it is gone.

That control is the environment selector, which picks the cloud environment that a Claude Code cloud session runs in. It appears only until the first message of a new session is sent, so its absence in a running session is expected. For a running cloud session of his own, Viktor takes a different route: he opens the **⋯** menu that follows the session title at the top and selects **Edit environment**. After changing what he needs in the environment's dialog, he saves with **Save changes**.